**CMS Coverage Connector for Claude: eight tools, including searches for both NCDs and LCDs, correct?**

Correct. The CMS Coverage Connector, which gives Claude access to Medicare Part B coverage policies from the CMS Coverage Database, has eight tools on its Claude marketplace listing:

- `get_contractors`
- `get_ncd`
- `sad_exclusion_list`
- `search_articles`
- `search_lcds`
- `search_nca_cals`
- `search_ncds`
- `whats_new_national`

NCD stands for National Coverage Determination and LCD for Local Coverage Determination, and each appears in the name of a search tool: `search_ncds` and `search_lcds`. Four of the eight names begin with `search_`, two begin with `get_`, and the remaining two are `sad_exclusion_list` and `whats_new_national`.